After learning that Claude rounds pictures up to multiples of 28 pixels, the developer of a floor-plan annotation tool wrote a step that adds blank margins to each plan before upload. He worried that room outlines would otherwise come back shifted.

That step can be deleted. Padding, the empty strip that brings each side up to the next multiple of 28, is something Claude adds itself, on the bottom and right edges only. The coordinate origin `(0, 0)` stays at the top-left corner, so padding does not move it. His job is only to resize the plan to fit the model's limits and send it to the Claude API unpadded. A plan sent at 924×1307, for instance, is padded to 924×1316 by Claude, and the returned coordinates still apply to the file he sent.